**I'm getting a new laptop. How do I take my Claude Desktop work with me? We run it in third-party mode.**

In Claude Desktop on third-party (3P), the setup that uses your organization's own inference provider, the move has one part on each machine. Start on the old device: look at what an export moves, so that you know what to expect afterward, and then export your data.

The new device takes three steps. First, import the data that you exported. Second, turn on your plugins, skills, and scheduled tasks. Third, set up your local MCP servers. Plan for all three, since the import step is only the first of them.